**Q: What happens if I ask Brand Voice for guidelines but give it nothing?**

The guideline-generation skill in Tribe AI's Brand Voice plugin for Claude Cowork begins by determining what the user has provided, and it has instructions for the case where no sources are available. Claude is told to check whether a discovery report exists from a previous run of the plugin's brand discovery command, `/brand-voice:discover-brand`. It is also told to check the file `.claude/brand-voice.local.md` for known locations of brand material. The remaining step is to suggest that you run discovery first with this command:

```
/brand-voice:discover-brand
```